**Q: Checking before I budget: a single MakeBox plan is enough for Lead Follow-Up for GoHighLevel and the other MakeBox GoHighLevel plugins, correct?**

Correct, going by the plugin's listing in the Claude marketplace. The listing for Lead Follow-Up for GoHighLevel says: "One MakeBox plan covers all the tools and all MakeBox plugins for GoHighLevel." The statement has two parts. The tools are the MakeBox tools for GoHighLevel, which the listing counts at more than 700 actions. The plugins are MakeBox's plugins for GoHighLevel, of which Lead Follow-Up for GoHighLevel is one. The claim is limited to MakeBox's GoHighLevel tools and plugins.